A ferry-timetable assistant runs on Claude with an encryption key held in the company's own key management service (KMS). Last month a permissions cleanup cut off Anthropic's access, and the team learned of it from a passenger complaint. The developer wants a push notification next time.

The `external_key.failed` event of organization webhooks, a beta feature of the Claude API, covers this case. Anthropic sends it when the KMS keeps refusing Anthropic's use of a customer-managed encryption key, for example after someone disables the key or removes Anthropic's access. She adds the type to `enabled_events` on an endpoint managed under `/v1/organizations/webhooks`.

Only a real refusal starts the event, and no test event exists. A KMS outage or timeout doesn't count as a refusal, so during one she might receive neither `external_key.failed` nor `external_key.recovered`.